An infrastructure manager at a shipping company has been told to modernize the encryption that the business relies on. His engineers want to begin swapping algorithms right away, but nobody can say where all of them are used.

Michael Moore, Anthropic's Cybersecurity Lead, recommends a different order for a post-quantum cryptography (PQC) migration, meaning the move to NIST's post-quantum standards. In the December 18, 2026 article "Seven security projects for defenders to start now," he says to start with an inventory of where the organization uses cryptography across three areas: its applications, its infrastructure, and its suppliers. After that, the team assesses the risk, prioritizes, and makes changes. For the manager, this means the algorithm swaps come last. His first task is to name an owner for the migration and begin the inventory, which Moore says should cover both key exchange and signatures.